A developer at a gardening retailer is building an advice bot with the TypeScript Agent SDK. It has to look things up online, and he wrote a post-processing step that throws away results from a forum full of bad tips.

The built-in `WebSearch` tool searches the web and returns formatted results, and its input already has domain lists. `WebSearchInput` requires one string, `query`. It optionally takes two arrays of strings, `allowed_domains` and `blocked_domains`.

```typescript
type WebSearchInput = {
  query: string;
  allowed_domains?: string[];
  blocked_domains?: string[];
};
```

A search that leaves out the forum could have this input:

```json
{
  "query": "when to prune hydrangeas",
  "blocked_domains": ["forum.example.com"]
}
```

Both domain fields are arrays even when they hold one entry. To fetch the content of one particular URL, the SDK offers a different tool, `WebFetch`.